One uploaded CSV can lead to three deliverables in a Claude chat: a financial model, a summary memo and a PowerPoint for sharing the results. Single-step changes work too, whether you want a spreadsheet explained in a Word report with commentary or you send a short request like this:

```
Convert this Word document to a presentation.
```

Format conversion, chained or simple, is a workflow of Claude's code execution and file creation feature, offered to Free, Pro, Max, Ultra, Team and Enterprise users on web, desktop and mobile.